**Which level wins when Claude Tag settings differ**

When a Slack channel and its workspace both set `model`, `enabled`, `guest_policy` or `environment_id` for Claude Tag, the nearest settings level with a value is the one that counts. A code channel can also draw on the channel it was started from, but only for `environment_id` and `instructions`. The beta Claude API reports the origin as `slack_channel` for the channel itself, `slack_workspace` for a workspace whose identifier starts with `slws_`, or `slack_parent_channel` for that parent, among other types, in the channel's `sources` field. This example uses a placeholder identifier.

```json
{"type": "slack_parent_channel", "slack_channel_id": "slch_..."}
```